**How do I know a piece of streamed content is finished, and where it belongs?**

*Building my own accumulator for Claude Messages API streams. I've been appending every delta to one big string, which falls apart once a response has several parts.*

Track content per block. Every content block in the stream opens with a `content_block_start` event, receives any number of `content_block_delta` events, and closes with a `content_block_stop` event, which tells you that block is over. "Any number" includes zero, because some blocks arrive whole.

For placement, use the block's `index`. It corresponds to the block's position in the `content` array of the final Message, so a block with `index` 1 ends up at `content[1]`. Keep one buffer per `index` and route each delta to it.